Dewi is setting up a new laptop before a hackathon. She already knows which Claude Code add-on she wants, she wants it in all her projects, and she would rather skip the review screens.

In a Claude Code terminal session, started with `claude` in a project, she can type `/plugin install` with both the plugin's name and its marketplace:

```text
/plugin install commit-commands@claude-plugins-official
```

This form installs the plugin at user scope, meaning it is available to her in every project on that machine, and it does so without a confirmation step. Picking the plugin from the command's suggestion list has the same effect. The behavior requires Claude Code v2.1.339 or later.

For a plugin she wants to review first, or install at a different scope, she should type the name alone and not pick a suggestion.